**Runner bugs in hill-climbing results**

A runner bug is a fault in the program that executes the eval, which can surface as numbers that look like findings. In `/claude-api hillclimb`, the claude-api skill's loop for improving a Claude app against a fixed eval, the signs in a round's results are a `$0.00` cost, a `0.0s` latency, rows missing the `usage` or `latency_s` fields behind those values, or a column that didn't move the way the round's change predicts. None of these counts as a result.